**Q: Clients always ask me whether last month's capital call actually went out of their account. Can the alts brief tell me that, or only that a notice was issued?**

It can, when Addepar is connected. The alts-brief skill in Anthropic's Claude for Financial Advisors plugin uses Addepar's private-fund cash movements, which match recent calls, contributions and distributions against actual cash-account activity. That answers "did that call clear?" rather than only "was it announced?" The skill relies on the platform's own matches. If Addepar leaves an item unmatched, Claude is told to report it as unmatched rather than pair it with a cash transaction itself.